**No "Connect GitHub" window after clicking "Turn on"**

An owner switches on Review in the Claude Ship settings, the feature activates at once, and no further window appears. The explanation is earlier setup work: the Claude GitHub App is already linked to the organization, or repositories were added before. The "Add" button above the repositories table brings in more repositories. This case arises while enabling Code Review for Claude Code on github.com, which Team and Enterprise organizations can do unless zero data retention is enabled.